**Q: I've inherited a pile of old partner integrations and need to explain to my manager why they eat so much engineering time. Does Anthropic's Code Modernization Playbook say what actually goes wrong with them?**

It does. The playbook says legacy integration patterns create significant maintenance burdens, and it names two causes. The first is point-to-point integration, where each system connects directly to another. Such connections evolve into complex webs of dependencies. The second is file transfer protocols, which struggle to meet real-time requirements. The playbook's legacy sample shows the second problem: a comment in its FTP-based Bash script says partners upload CSV files every 4 hours. Integration modernization is one of four use cases the playbook describes for agentic coding tools like Claude Code.